The discernment-nudge skill, kept in Anthropic's anthropics/skills repository on GitHub, has Claude append a few follow-up questions (the "nudge") to substantive answers. It tells Claude to leave the nudge off when the user asked for an opinion or take, as in "What do you think about X?" or "what's your read?" This holds even when the answer contains data. The skill reasons that the frame of such a reply is perspective rather than authoritative claims, and it calls a nudge to "verify" a take a category error, since takes are weighed, not fact-checked.